`response.content` holds the content blocks of Claude's reply in the Anthropic Python SDK, and the Python "Build an MCP client" tutorial (MCP Python SDK 2.4.0 or higher) checks it before saving a final reply. After `refusal` and `max_tokens` have been handled, any `stop_reason` other than `tool_use`, usually `end_turn`, counts as complete. The reply is appended to the conversation only when `response.content` is non-empty, because the Messages API rejects an empty assistant message.

```python
if response.stop_reason != "tool_use":
    if response.content:
        self.messages.append({"role": "assistant", "content": response.content})
    break
```